The memory cleanup for a code-review bot finished last night, yet new reviews still repeat outdated style advice. The developer's sessions are still attached to the old store. A dream, the research-preview Claude Managed Agents job that reorganizes agent memory, leaves its input store unchanged and writes a new one, which has to be attached to future sessions.

With the Python SDK and a `completed` dream, the developer picks the entry of type `memory_store` from `outputs`, then passes its ID as a session resource:

```python
output_store_id = next(
    output.memory_store_id for output in dream.outputs if output.type == "memory_store"
)

session = client.beta.sessions.create(
    agent=agent_id,
    environment_id=environment_id,
    resources=[
        {"type": "memory_store", "memory_store_id": output_store_id},
    ],
)
```

Here `agent_id` and `environment_id` identify the bot's existing agent and environment, and the new session uses the rebuilt store.